Writing in-line tool code with the Model Context Protocol (MCP) SDKs was very hard for developers whose servers bridged instances through common storage, because the SDKs then offered no hooks for integrating a storage layer. The tool itself had to carry special logic for working with that storage. SEP-2322 (Multi Round-Trip Requests, created 2026-02-03, status Final) counted this among the drawbacks of the persistent storage layer shared across server instances, one way of matching replies to server-initiated requests with running tool calls.